**I was told every machine must have git before a git-hosted plugin marketplace works in Claude Desktop on 3P. Still true?**

It depends on the version. Before Claude Desktop 20.12914.0, yes: install Git for Windows on Windows, the Xcode Command Line Tools on macOS, and the `git` package on Linux.

From Claude Desktop 20.12914.0 onward you can skip that installation, with two exceptions. Git is still required when a marketplace entry in your configuration sets `credentialKind` to `"userGit"`. It is also still required for marketplaces that users add themselves in **Code**. If either applies to your fleet, keep git installed even on the newest versions.